**A conversation between two engineers about a long-running research agent**

*The agent uses the Claude API with Claude Mythos 5.2, a model with preserved thinking: each `thinking` block's `signature` records the conversation before it, and rewriting already-sent messages invalidates the blocks that follow.*

**Ines:** Our sessions run for hours, so we trim. Which trimming code do I have to read?

**Tom:** Every path that shortens, summarizes, reorders or rewrites messages we already sent. That covers sliding windows, keep-last-N, client-side summaries, "micro-compaction" of old tool results, media caps, and the context-length recovery that runs after an error.

**Ines:** What about compaction that the API does?

**Tom:** The check compares the conversation as we sent it, so the API's own threshold compaction and context editing never count as edits.

**Ines:** We write our own summary at turn forty. What is the fix?

**Tom:** Find out one thing first: after the summary, do we replay any turns verbatim? There is more than one fix recipe, and that answer selects the one that applies.

**Ines:** We also tack "tokens used so far" onto the latest user turn. It isn't trimming.

**Tom:** That pattern is called injection. A reminder, status line or token count is appended for a single request, then removed or rebuilt on the next one, so the earlier turn comes back different.

**Ines:** But `prefix_diff.py --scan`, the regex scan of our repo, reported nothing.

**Tom:** For injection it looks for reminder tags stripped with a regex. We rebuild the turn from a template, which the patterns may not know. An empty scan doesn't prove compliance, so capture consecutive requests and diff the pairs:

```text
python3 shared/preserved-thinking-migration/prefix_diff.py captures/conversation-0001.jsonl
```